**Checking and keeping Ultracode in an Agent SDK session**

Whether a session is able to run Ultracode and whether Ultracode has been asked for are separate questions, and a request does not mean it is in effect. Since release 0.3.284, the Claude Agent SDK for TypeScript has answered them in `getSettings()` through `applied.ultracodeAvailable` and `applied.ultracodeRequested`. In the same release, enabling Ultracode stopped moving effort to `xhigh` and left the level as it was, while changing the level through `effortLevel` with no `ultracode` alongside it switched Ultracode off. The enabling call is `applyFlagSettings({ ultracode: true })`.